**What `read_write` allows in an `s3_mount` folder**

`read_write` is one of the two `mount_as` modes for an `s3_mount` resource, an S3 folder mounted into a Claude Managed Agents sandbox on Amazon Bedrock (beta API). In this mode a tool can create, replace and delete files. It cannot append to a file or rename one. A save that appends, renames or changes a file in place fails and can leave the file empty, so a tool should build the file elsewhere and then copy it into the folder.